**`mid-conversation-tool-changes-2026-07-01` for late tools**

The beta header `mid-conversation-tool-changes-2026-07-01` lets an application give Claude a newly discovered tool on a platform that lacks the `inline-tools-2026-09-15` header. There are two steps. First, append the tool to the end of `tools` with `defer_loading: true`; the prefix check, which verifies that what came before a thinking block is unchanged, doesn't count this as a change. Second, offer the tool by name in a system message:

```json
{
  "role": "system",
  "content": [
    {
      "type": "tool_addition",
      "tool": { "type": "tool_reference", "name": "search_tickets" }
    }
  ]
}
```